`ping` events have no fixed count in a Claude Messages API stream: any number of them can be scattered through the server-sent events of one response. Each looks like this:

```sse
event: ping
data: {"type": "ping"}
```

They aren't the only events outside the core message flow. New event types may be added under the Claude API versioning policy, so a stream reader should handle unknown types gracefully too.